Kwame, a backend engineer, is asked to review many pull requests and replies in dozens of Slack threads. He wants a morning summary that knows which reviews are his and which threads he has already answered.

In the daily-brief quickstart from `anthropics/claude-quickstarts`, a scheduled Claude Managed Agents agent, the Reader section of `preferences.example.md` supplies this. It gives the reader's name, Slack user ID and GitHub login; the template's placeholders are `U0456789123` and `your-login`. The agent uses these to find pull requests waiting on the reader and threads the reader already answered, so Kwame enters his own values.

A second line in the Reader section states what the reader acts on: reviews and decisions waiting on them, incidents and their follow-ups, and people who are blocked.